A regional hospital supply distributor gives its staff Claude through a Claude Enterprise (claude.ai) organization. Every Monday, an IT engineer compares the HR export with the member list by hand, then clicks through admin screens to add newcomers and drop leavers. She wants a script to do it.

The user management endpoints of the Admin API cover this work for Claude Enterprise. With them, her script can list members and look them up by email address, change a member's role, and remove members. It can send invites and withdraw them, manage the enterprise's groups and their membership, and read the organization's custom roles. A beta endpoint also signs a member out everywhere without removing them.

The script authenticates with an Enterprise Admin API key carrying the scopes its requests need, and calls paths such as `GET /v1/organizations/users` and `POST /v1/organizations/invites` on `https://api.anthropic.com`.